Three analysts cover security for a growing retail chain, and the number of systems they watch has outrun what they can handle by hand. Their manager worries that a gap will be found by an attacker before anyone on the team gets to it. She is looking at Tenable Hexa AI, the Claude-powered agentic AI engine of the Tenable One Exposure Management Platform. Its listing on Claude Marketplace names three uses: coordinating complex workflows at machine speed, eliminating manual drudgery, and scaling operations before attackers can exploit security gaps. The third matches her concern about timing, and the second matches the repetitive work that fills her analysts' days. The listing describes the means as an autonomous fleet of AI agents that Hexa AI orchestrates.